**Marketplace, MCP and version keys in Claude Code managed settings**

`disableSideloadFlags` and `strictKnownMarketplaces` work as a pair in the managed settings example of Anthropic's AI-native SDLC playbook (August 21, 2026). The playbook says they mean every skill, agent, hook and MCP server on an engineer's machine arrived through the organization's approved plugin marketplace, never from a home directory. `allowManagedMcpServersOnly` makes the agent's tool surface an allowlist owned by the platform team, and `requiredMinimumVersion` refuses to start on a version below the approved floor.

```json
{
  "disableSideloadFlags": true,
  "allowManagedMcpServersOnly": true,
  "strictKnownMarketplaces": [ { "source": "github", "repo": "example-corp/approved-plugins" } ],
  "requiredMinimumVersion": "2.1.193"
}
```